# Where the old connect token lives in each kind of MCP tunnel install

An MCP tunnel in Claude Enterprise is served by one or more installs of the tunnel stack. The tunnel client in each install reads a connect token at startup. During a planned replacement, the old token stays active until no install uses it, since revoking a token disconnects any install that still depends on it. What happens to the stored copy of the old token varies with how the install is deployed.

| Install type | How it gets the new token | What becomes of the old copy |
|---|---|---|
| Helm, with a Secret you create | A new Secret, named in `tunnel.connectTokenSecret` | The old Secret is deleted after revocation |
| Helm, with a secrets tool | The tool writes into the same Secret | The Secret is kept |
| Docker Compose | `data/connect-token` is overwritten | Your secrets manager holds the old token |

**Helm with your own Secret.** Write down the previous value of `tunnel.connectTokenSecret` before changing it. That name identifies the Secret to delete in that cluster once the Owner has revoked the token.

**Helm with a secrets tool.** No second Secret is created, so the deletion step doesn't cover this cluster. Changing `tunnel.tokenVersion` to any new value and applying the change restarts the pods. Argo CD and `kubectl apply` (including Kustomize) installs follow the Helm instructions wherever their tool has none of its own.

**Docker Compose.** The step called **Store the new token** replaces the file's contents. Confirm beforehand that the secrets manager has the old token, and leave it there until revocation. If the switch fails and the cause can't be corrected immediately, rerun that step's command and enter the old token to put it back.

A leaked token is a different case: use the procedure for responding to a leaked credential.